After moving a research agent to smaller follow-up requests, an engineer wonders how much can be stripped out. The system prompt and tools are gone from later turns, so the reasoning settings and output configuration look removable too.

They are not. Message threads on the Claude API (beta, header `message-threads-2026-08-12`) store a conversation on a create request and extend it with continue requests. A group of fixed fields must appear on every request of the thread, with the values used at creation:

- `model`
- `tool_choice`
- `thinking`
- `mcp_servers`, apart from each server's authorization token
- `context_management`
- `output_config`
- the `skills` in `container`
- the top-level `cache_control`
- the set of betas in the `anthropic-beta` header

A practical approach is to keep these settings in one shared object and merge it into each request. `system` and `tools` follow the opposite rule and go on the create request only.